**I've been wondering how far an agent can actually go on my Mac with MacOS-MCP. Is it just clicking around, or can it do real work?**

It covers more than clicking. The Claude marketplace listing for MacOS-MCP, an open-source MCP server for macOS, says it enables LLM agents to perform real-world tasks and gives six examples: app launching, window management, UI interaction, browser automation, desktop state capture and shell execution. An agent connected through it can therefore start applications, handle windows, operate interface elements, drive a browser, capture the current state of the desktop and run shell commands. MacOS-MCP carries out these tasks using the accessibility and automation APIs that are native to macOS.